**A fresh credential each time a shell script runs**

Shell scripts that talk to Claude Models on Google Cloud (Anthropic managed) over plain HTTP should obtain their credential at run time, since Google access tokens last only a short while and are not meant to be stored. The token comes from Application Default Credentials and travels in an `Authorization: Bearer` header. Where the gcloud CLI is available, this command prints one:

```bash
gcloud auth application-default print-access-token
```